Checking on an overnight run, a physicist sees one query listed as unfinished and then, further along the same line, as finished. Which should he believe? In the math-proof plugin's siege skill, a query is a self-contained question sent to a worker sub-agent, and `index.md` in the run directory DIR holds one line for each. The two shapes are:

```
query | status | abstract
query | status | abstract | re-run: status | abstract
```

The status is "answered", "partial" or "no answer". The second part appears when a query was not answered the first time and a fresh worker was launched for it. When a re-run status is present, it is the one that holds. A line that says "partial" and then "re-run: answered" therefore points to a finished result, and the judge that plans the next round reads it that way.